Streaming, as a latency change for a Claude API application, works mainly on perception: it shortens the wait people feel more than it shortens the total time. It is worth proposing when the code does not yet stream and a person watches the response arrive. A proposal to add it should state that limit plainly. For a caller that nobody watches, such as a nightly job, streaming is not a relevant change and is left out of the recommendations.